Imagine a job in which Claude Opus 5 has to produce a 200K-token document in a single response. A synchronous Messages API call cannot deliver it, because output there tops out at 128K tokens. The job does fit under the 300K-token ceiling that is available, in beta, for batch requests. To reach that ceiling, the developer submits the work through the Message Batches API and includes the beta header `output-300k-2026-03-24`.